**All I got was "This subscription couldn't be linked", with access to Azure already verified. What do I change on my end?**

Nothing in Azure. Anthropic's Verification Portal verified the access, so the setup there should stay untouched. For this message, the next step is to contact your Anthropic account team and give them the subscription ID.

Some other messages for a verified but unlinked Azure subscription can involve linking again, for instance after deploying a Claude model when no usage was found in Microsoft Foundry. This one doesn't. If your own customers use Claude through your product, the direction is the same: don't link again, and contact the account team.